Owen built a small plugin for Claude Code and pasted a database password into its `.mcp.json` file, figuring that it would never leave his laptop. Now he plans to work on a partner company's server from Claude Desktop.

He should take the password out first, because it can travel. For SSH sessions, which run Claude Code on a remote machine, Claude Desktop copies most of the user's enabled user-scope plugins to `~/.claude/remote/plugins/` on that machine. It copies most of the plugins and skills enabled on the user's Claude account to the same folder.

Desktop doesn't redact the copies. Any secret in those files is copied too, and that includes a plugin's `.mcp.json` file. If Owen's plugin is enabled at user scope, his password can end up on the partner's server, so he reviews his enabled plugins and skills before connecting.